A Verified listing for a connector, combined with signing in with Claude (beta), gives a developer a way to acquire users. People who add a connector that has a Verified listing can sign up for the developer's service from inside Claude, using their Claude account. The sign-up dialog box stays off for a listing until the developer asks Anthropic to turn it on, and some people never see it.